The SCM connector is an optional part of the orchestrator for Claude Code self-hosted environments, the orchestrator being the optional autoscaling process that starts runners. The connector isn't available. Its tunnel is a WebSocket connection to `api.anthropic.com`, and because the connector is unavailable, that tunnel doesn't open. Self-hosted environments, which run Claude Code cloud sessions on infrastructure your organization operates, are off by default and in public beta on Team and Enterprise plans.